A client that sends the wrong type of key to the Claude Compliance API might be expected to see 401 Unauthorized, but most endpoints respond differently. If the credential is not a Compliance Access Key (`sk-ant-api01-...`) or an Admin API key (`sk-ant-admin01-...`), or if no key is sent, all endpoints other than organization settings and Security posture return a 404. That error case is named Request not authenticated.